**Writing a typed client. What's the response shape for Claude Tag's Get Bundle Plugins?**

The beta Claude API method `GET /v1/organizations/claude_tag/bundles/{bundle_id}/plugins` returns a `BetaClaudeTagBundlePlugins` object, which describes the Plugins a Bundle holds. It has three fields:

- `type` is the fixed value `"bundle_plugins"`.
- `bundle_id` is a string with the Bundle's identifier, and it starts with `capp_`.
- `plugin_ids` is an array of strings, each one a Plugin's identifier.

For your types, that means a string literal for `type`, a plain string for `bundle_id`, and a list of strings for `plugin_ids`. The array's items are bare identifiers and not nested Plugin objects.